**`parent_tool_use_id` on Claude Agent SDK stream events**

`parent_tool_use_id` is the field used to attribute output to a subagent in the Claude Agent SDK, but on stream events it is always empty: `None` in Python and `null` in TypeScript. Stream events are emitted for the main session only, and token-level deltas from subagents aren't forwarded. Complete messages carry `parent_tool_use_id`, so read it from those when you need to know that output came from a subagent.